Every few minutes, a timer in a customer-support ticket router throws away its Claude client and builds a new one. The developer added it out of worry that the client would keep using whichever identity token it saw at startup.

That timer is unnecessary with Workload Identity Federation and Idira Secure Workload Access (SWA). The identity token is a JWT-SVID, a short-lived JWT that the workload exchanges for an Anthropic access token. When `ANTHROPIC_IDENTITY_TOKEN_FILE` is set, the Anthropic SDK rereads that file each time it needs a new access token, and spiffe-helper replaces the file's token before it expires.

The in-memory alternative follows the same pattern. If the router passes the SDK a token provider, a function that fetches the JWT-SVID from the SWA Agent, the SDK calls that function whenever a new access token is needed.